**True or false: offering ZDR to end customers through Amazon Bedrock**

Each statement concerns a company that wants to offer zero data retention (ZDR) to its eligible business customers, known as end customers, from AWS accounts on Amazon Bedrock.

**1. Every company that uses Claude on Amazon Bedrock already has an Anthropic organization.**
False. One that uses Claude solely through Bedrock might have none. Before access is requested in AWS, its admin creates a free account in the Verification Portal (https://portal.anthropic.com) and selects **Company or organization**. The company's user profiles are created in that organization afterward.

**2. Talking to the Anthropic account team can wait until something breaks.**
False. The conversation comes before setup. List the AWS accounts you intend to use, identify those serving Claude Fable, and ask two things: whether you can offer ZDR, and whether previously accepted terms cover it.

**3. An account that serves Claude Fable needs extra care at two points.**
True. Don't opt it in before the account team replies. Don't change the retention mode of an account or project serving Claude Fable either, because `none` can block that model; contact the team instead.

**4. The request that checks a model's allowed modes works on both Bedrock endpoints.**
False. Only `bedrock-mantle` has it. It appears under "Check a model's effective mode and allowed modes" in AWS's data retention guide. Send it for every model you use other than Claude Fable before changing the mode. A model it doesn't find might be offered only on `bedrock-runtime`, and you test that one after setting the mode.

**5. Setting the retention mode to `none` once covers all regions.**
False. The setting, which makes Bedrock block any model that would store requests or responses, is applied in each region you use and only in accounts that have ZDR.